Short voice memos upload without trouble, but a longer recording is refused as too big. The volunteer who administers a community radio station's server checks the browser response and finds `413 Request Entity Too Large`.

The station's app uses Zoom Scribe fast mode, the synchronous transcription path. In the partner-built Zoom plugin of anthropics/knowledge-work-plugins, the Scribe troubleshooting guide "Common Drift and Breaks" gives the likely cause of this status: a reverse proxy, the server in front of the app, rejected the upload before the request reached the app.

The guide's known deployment check applies if nginx fronts the app. In that case, `client_max_body_size` should be raised to match or exceed the server-side upload limit. Scribe's own current fast-mode limits remain in place, with a maximum file size of `100 MB` and a maximum duration of `2 hours`.